Audio and video streams and transcripts from a Zoom meeting, delivered along with participant events, come from RTMS, Zoom's real-time media system. In-meeting events such as `onUserJoin`, `onActiveSpeaker`, `onUserUpdate` and `onReceiveChatMsg` come from the Zoom Meeting SDK instead. The Zoom plugin for Claude draws this distinction in its event-subscription guide to show that Zoom's event systems differ in what they provide.